Both `session.thread_terminated` and `session.thread_idled` are limited to child threads, the subagent threads of a multiagent Claude Managed Agents session. The terminated type fires when a child completed its work or when the thread was archived. Neither webhook is sent for the primary thread. When the primary thread ends, Managed Agents reports it as `session.status_terminated`.